**Can we clear our old Claude Enterprise data faster?**

*We've migrated and would like the stored data gone sooner. Can I just turn the retention period down, and will that catch everything?*

You can shorten the custom data retention period in Claude Enterprise, down to a minimum of 30 days. Finish your exports first: anything outside the new period is scheduled for permanent deletion as soon as you save.

It won't catch everything, though:

- The period doesn't cover the memory of users you've already removed.
- Chats in projects follow the project retention period instead.
- Artifacts published with a public link aren't deleted.

For deleting a removed user's data, contact Anthropic Support.